**Q: Code review question. Our Python launcher starts with `env = os.environ | {...}`. The host environment holds the environment key, so isn't that a leak?**

Not with this Claude Managed Agents (beta) launcher pattern. The merged `env` goes to the `docker` command, and only allowlisted names are forwarded into the container with `-e`:

```python
SANDBOX_ENV = (
    "ANTHROPIC_ENVIRONMENT_ID",
    "ANTHROPIC_WORK_ID",
    "ANTHROPIC_SESSION_ID",
    "ANTHROPIC_WORK_SECRET",
    "ANTHROPIC_BASE_URL",  # forwarded only when set on this host
)
env = os.environ | {
    "ANTHROPIC_WORK_ID": work.id,
    "ANTHROPIC_SESSION_ID": work.data.id,
    "ANTHROPIC_WORK_SECRET": work.secret or "",
}
forward = [arg for name in SANDBOX_ENV for arg in ("-e", name)]
launcher = await asyncio.create_subprocess_exec(
    "docker", "run", "--rm", "--detach", *forward, "your-image", env=env
)
```

Here `work` is the item claimed by the SDK poller, and the worker inside authenticates with its per-session secret. If you replace `docker run` with another launcher, hold it to the same rule: never forward the environment key or your API key.